To get a prototype that is closer to production-ready from the outset, a user links a code repository so that Claude understands its architecture, components and styling patterns. To match a certain look, the user uploads a wireframe, a screenshot of a competitor's product or an earlier design, other visual inspiration, or a slide deck or document in the desired style. Both are ways of adding context to a Claude Design project, and attachments can be added whenever they are needed.